**Q: Got a 400 after putting a `role: "system"` message right after Claude's plain text reply. Thinking signature mismatch?**

No, that 400 is about placement. In the Claude API, a mid-conversation `role: "system"` message has two legal positions: after a user message, or after an assistant message that ends in a server-tool result. An ordinary assistant text reply is neither, so the request is rejected.

A binding failure is a separate thing. It happens on models with preserved thinking when content before a thinking block no longer matches what produced that block. Your error has a simpler fix: move the system message so it follows a user message. In an agent loop, the user message carrying the `tool_result` blocks works.